**Is there a per-outcome tally on a Claude batch, or do I have to count successes and failures myself?**

The tally is built in. In the Message Batches API, the Message Batch object includes a `request_counts` field that sorts its requests into five counters: `processing`, `succeeded`, `errored`, `canceled` and `expired`.

Right after you create a batch containing two requests, both sit under `processing` and the other four counters are zero:

```json
{
  "request_counts": {
    "processing": 2,
    "succeeded": 0,
    "errored": 0,
    "canceled": 0,
    "expired": 0
  }
}
```

An `errored` count of 0 in the creation response says nothing about whether your input is valid, because each request's `params` object is validated asynchronously and validation errors are returned once the whole batch has ended.